Project updates, collaboration decks and research sprints were the examples Anthropic offered on April 9, 2026 of what non-engineering functions delegated to Claude. Teams in areas like operations, marketing, finance and legal kept their core work, Anthropic said, and handed over what sits around their most critical tasks. The product receiving that surrounding work was Claude Cowork.